Protocol version 2026-07-28 is the MCP version that claude.ai connectors negotiate by default on Claude Code installs that fetch no flags, a change made in Claude Code 2.1.295. Anyone on such an install who does not want the new default can opt out by giving the value `legacy` to `MCP_PROTOCOL_NEGOTIATION`.